**`pathToClaudeCodeExecutable` and MCP tool policies (TypeScript Agent SDK)**

The `pathToClaudeCodeExecutable` option points the TypeScript Agent SDK at a specific `claude` binary, and that binary's version decides whether per-tool policies work. A Claude Code executable older than v2.1.301 ignores the `McpServerToolPolicy` list on an in-process MCP server. With such a binary, `always_ask` and `always_deny` are not enforced, and every call to the tool goes through the permission flow instead. The list also needs Agent SDK v0.3.301 or later.